**Q: My understanding is that `/change-request` in the Operations plugin only produces an impact analysis, so I'd still write the rollback plan separately. Correct?**

No, the rollback plan is included. In the Operations plugin from Anthropic's anthropics/knowledge-work-plugins repository, `/change-request` creates a change management request that covers impact analysis, a rollback plan and approval routing.

```
/change-request
```

You describe the change, and the command returns four things ready for approval: an impact analysis, a risk assessment, a rollback plan and a communication template. A description of the change is enough to run it standalone. Connecting an ITSM (IT service management) tool or a project tracker enhances it.